Seeing a green-looking settings screen doesn't satisfy Dmitri, an engineering manager at a mobile app company. He has just added the token for Claude's GitLab account and wants proof that real project data comes back before he announces the setup at standup.

A small read request tests the Claude Tag GitLab connector end to end. Dmitri picks a channel where GitLab applies, meaning one that the connector covers, and asks Claude to list the open issues in one of the company's GitLab projects, such as their Android app. When access is configured correctly, Claude returns the issues without prompting for credentials. No prompt is needed because Agent Proxy injects the token on every API request to the GitLab host, at the network boundary outside the sandbox. The project should be one that Claude's GitLab account can reach through its group or project membership.